**Which context-management patterns will keep breaking preserved thinking on every long conversation, rather than being a bug I fix once?**

Four patterns make up tier 3, the recurring tier, for Claude API models with preserved thinking such as Claude Fable 5.1. On these models a `thinking` block becomes invalid when earlier history changes. The first pattern is tail-kept compaction, which retains recent turns after summarizing. The second is background compaction, where a second request writes the summary while the session continues and the summary is then swapped in. Rolling truncation and a pinned document rewritten every turn are the other two. Each recurs on every conversation that reaches it, so measure the dropped thinking and then decide.